**Q: Agent makes a file in its cloud container. How do I get it out? (Claude Managed Agents)**

Have the agent write it under this directory:

```
/mnt/session/outputs/
```

Anything written there comes back through the Files API and can be downloaded. Anthropic's "Ship Your First Managed Agent" workshop, in the anthropics/cwc-workshops repository, demonstrates this in Part 4. The agent writes and runs code in its sandbox, meaning its cloud container, to build a postmortem PDF for a fictional incident. The file returns through the Files API, and the workshop's dashboard shows a download button under the chat.